**Q: My breakout rooms exist now, but I still have people who aren't in any of them. What's the way to find them and put them in a room with the Zoom Web SDK?**

The Breakout Rooms reference in the Zoom plugin for Claude does this in two calls. First, `ZoomMtg.BreakoutRoom.getUnassignedAttendeeList` returns the unassigned attendees in `response.result.unassignedAttendeeList`. Then `ZoomMtg.BreakoutRoom.assignUserToBreakoutRoom` places one person in a room, given the room's ID as `targetRoomId` and a numeric `userId`.

```javascript
ZoomMtg.BreakoutRoom.getUnassignedAttendeeList({
  success: (response) => {
    const unassigned = response.result.unassignedAttendeeList;
    console.log('Unassigned:', unassigned);
  }
});

ZoomMtg.BreakoutRoom.assignUserToBreakoutRoom({
  targetRoomId: 'room-id-here',
  userId: 12345678,
  success: (response) => console.log('Assigned:', response),
  error: (error) => console.error('Error:', error)
});
```